Robotic arms on a furniture factory's line log their cycle times to a Model Context Protocol (MCP) server on the shop-floor network. The plant's IT rule is that nothing on that network gets an internet-facing address. A developer still wants a Claude agent to read the logs and summarize which stations are slowing down.

Needing Claude to use an MCP server that can't have a public endpoint is one of the conditions for choosing an MCP tunnel. The tunnel gives Claude a path to the private server, and its connections start inside the factory network, so the firewall needs no inbound rules.

An agent built with Managed Agents or the Messages API falls under Claude Platform, where MCP tunnels are in research preview and the developer has to request access. Were the server already reachable from the internet, a direct connection through an MCP connector would be the right choice instead.